A developer who saw a conference demo of an agent building whole applications wants to read the instructions it was handed. Those instructions are in Anthropic's GitHub repository anthropics/riv2025-long-horizon-coding-agent-demo, in the file `prompts/canopy/BUILD_PLAN.md`. That file is a project specification telling the demo's autonomous coding agent to build Canopy, a sample JIRA-like project management application.

The repository's agent system builds full-stack applications from GitHub issues, using AWS Bedrock AgentCore and the Claude Agent SDK. It was built for the AWS re:Invent 2025 demo and is now archived and no longer maintained. Its README says the code is provided as-is for reference, with no further updates, bug fixes or security patches, and that issues and pull requests will not be reviewed. Anyone adapting it is told to treat it as a starting point rather than a production-ready template.